**Q: I administer our Claude Enterprise organization, and we have left MCP-delivered skills disabled. Will that default hold, or is there a deadline I should plan around?**

There is a deadline. According to the Claude changelog, skills from MCP servers turn on by default for eligible Team and Enterprise members on January 21, 2027. Admins can keep the feature off by changing two settings before that date. The feature in question is Skills over MCP, which lets a connected MCP server give Claude skills, the instructions for doing a task well, alongside its tools. It was off by default for Team and Enterprise plans when it became generally available, with organizations able to turn it on themselves. An admin who wants it to stay off should change both settings ahead of January 21, 2027.